A paraplanner is preparing a transition for a client who arrived with funds bought elsewhere over many years. He needs to see which holdings already fit the assigned model portfolio and which have no place in it.

Step 3 of the portfolio-rebalance-review skill, part of Anthropic's Claude for Financial Advisors plugin, produces a mapping table for this purpose. Each row runs current holding → model position → fit, and the fit takes one of three values: matched, close substitute or orphan.

An orphan is a holding with no counterpart in the model. For that row the skill tells Claude to write "— none in model" in the model-position cell, and never to fill the cell with a substitute Claude picked. The paraplanner can read down that column to find every holding the model doesn't cover.